Savings from making a Claude agent time-aware depend heavily on the workload. Anthropic's numbers for the typical task range from 47% less time on DRACO research tasks (one Claude Opus 5.5 agent, `medium` effort) to 14% on HLE and 7% on an internal physics set, where 3.0 points of score were lost. A larger cut in both time and cost came from dropping effort to `low`, with a larger score loss attached. The milder option behind these figures is the elapsed-time lever: say that time matters, and show the elapsed time on each request.